**OpenTelemetry events as Claude Code's audit data**

OpenTelemetry events, which Claude Code exports through the logs/events protocol, serve as the audit data source for Claude Code activity. An organization can send them to a Security Information and Event Management (SIEM) platform. Event export uses the logs exporter, which is chosen with an environment variable after telemetry is enabled:

```bash
export CLAUDE_CODE_ENABLE_TELEMETRY=1
export OTEL_LOGS_EXPORTER=otlp
```